# Troubleshooting: Claude Cowork usage appears to be falling

**Symptom.** Reported Claude Cowork spend, tokens or messages decline over several weeks during an enterprise rollout, although members say that they are still delegating work.

**Likely cause.** Members are moving to the unified Claude experience, which brings Chat and Cowork together on Enterprise plans. For those members, chat and Cowork usage is reported under `Chat and Cowork unified` instead of under Chat or Cowork.

**Does switching data sources help?** It does not. Cowork usage data comes through two channels, the admin dashboard in claude.ai and the Analytics API (Enterprise plan only), and both apply the same categorization.

**Fix.** Include `Chat and Cowork unified` whenever you add up Cowork spend, tokens or messages. A total that omits it seems to shrink as more members move over.

**Related checks**

- *The headcount looks wrong.* Do not add the products together to count people. Use the overall active users figure.
- *A connector or skill seems underused.* The dashboard's Top connectors and Top skills cards leave out `Chat and Cowork unified` usage, so they do not reflect that activity.
- *Today's activity is missing.* The admin dashboard, also called claude.ai org analytics, refreshes daily. Yesterday's data is available today, so a session from this morning shows up tomorrow.

Once the totals are corrected, the dashboard lets you view Cowork next to Chat and Claude Code, from active users to Cowork sessions.